**How does the GitLab token get onto Claude's requests in Claude Tag?**

*Do users need to paste the token into threads, or does Claude attach it from inside its sandbox?*

Neither. An admin saves the token once on the Claude Tag GitLab connector, and Agent Proxy adds it automatically to every API request bound for your GitLab host. The injection happens at the network boundary, outside the sandbox.

The host is `gitlab.com` by default, or your own hostname if you added a self-managed instance under **Advanced > Allowed websites**. The token covers GitLab API requests only and does not authenticate git, so HTTPS clones of private projects and HTTPS pushes to any project still fail.